**Deciding which output to open first**

A parking-garage operator's permit assistant is down, and a new teammate asks where to look for the cause.

Self-hosted Claude Managed Agents splits the story across two logs. The migration log records the database schema change that runs before the servers start, and the server log records what happens from then on. A schema problem belongs to the first, and later trouble belongs to the second.

On Docker Compose, one command run in the directory containing `docker-compose.yml` prints both:

```bash
docker compose logs migrate cma-server
```

On Kubernetes, this prints the end of every server's log:

```bash
kubectl -n cma-server logs -l anthropic.com/role=server --prefix --tail=20
```

Swap in `--tail=-1` to search the complete server log instead of only its end.